To forecast when the spending cap will hit, an astronomy club's observing-night planner multiplies all usage by the lead agent's model price. The forecast is off, because the weather and star-chart helpers run on cheaper models. Near the cap, the session also reports that it needs an action from the app, where the developer expected a budget pause.

Both follow from how Claude Managed Agents (beta) applies a session budget, the single cap shared by all threads of a multiagent session. Each thread's consumption is priced at the model that served that thread, so one flat rate misjudges a mixed roster. For the running total, the session-level `usage.list_cost` is authoritative; per-thread figures don't sum to it.

At the session level, a thread waiting on `requires_action` outranks the cap. Budget pauses remain visible per thread, as `stop_reason: budget_reached` on `session.thread_status_idle`.